**Reconnect in the `/mcp` server menu of Claude Code**

**Reconnect** is an option in a server's menu inside `/mcp`, the Claude Code command that shows MCP server status. It starts a plugin's stdio MCP server that Claude Code skipped. The skip happens when a connection to that server failed less than 15 minutes before you ran `claude --debug`. In the new session, select **Reconnect** first, and then open the debug log at `~/.claude/debug/<session-id>.txt` to read the startup error.